**Q: Which version and beta headers does Claude Tag Get Bundle Target take, and are they mandatory?**

The beta Get Bundle Target endpoint of the Claude API, which retrieves one attachment of a Bundle to a Slack channel or workspace, accepts two such headers, and both are marked optional. `anthropic-version` is a string, and `anthropic-beta` is an array of `AnthropicBeta` values. Anthropic's example request sends both, with these values:

```
anthropic-version: 2026-10-21
anthropic-beta: experimental-claude-tag-2026-10-21
```

With curl, each goes in its own `-H` flag on the call to `GET /v1/organizations/claude_tag/bundles/{bundle_id}/targets/{target_id}`.